**Q: What do the ✓, ⚪ and ✗ symbols mean in the corporate-legal plugin's integration report?**

The cold-start-interview skill in Anthropic's corporate-legal plugin reports each integration in one of three states. A ✓ means connected and tested. A ⚪ means configured but not verified, and it comes with a one-line how-to for confirming in your MCP settings. A ✗ means not found, and the report names the manual alternative the feature will fall back to and explains how to connect. If you set up a connector later, re-run the check with:

```
/corporate-legal:cold-start-interview --check-integrations
```